Coverage for protected health information (PHI) under Anthropic's HIPAA readiness attaches to eligible Claude API features, not to everything that carries the Claude name. A developer whose organization is HIPAA-enabled should not assume that the coverage follows them into other products. Among the products outside it are the consumer plans, namely Claude Free, Pro, Max, and Ultra, along with Claude Code.